A maintainer is designing an extension point through which users of a Rust library plug in their own asynchronous logic. He wants it to be pleasant to implement and able to take more inputs later.

For anthropics/anthropic-sdk-rust, Anthropic's Rust SDK for the Claude API, CLAUDE.md prescribes the shape. A trait that callers implement has methods that return `impl Future + Send`. The reason given is the caller's convenience: with that signature, they write `async fn`. The inputs come in one request or context value, which can gain fields, so a later input becomes a new field on that value.

The rule differs when users are not meant to supply implementations. A trait that only this crate implements is sealed, meaning that code outside the crate cannot implement it.